**SSE deprecation on Claude.ai: what do I actually have to do?**

That depends on whether your MCP (Model Context Protocol) server is new or already running. The draft announcement `drafts/announcement-sse-deprecation.md` in Anthropic's GitHub repository anthropics/claude-ai-mcp lists two items under "Action Required". For new servers, the instruction is direct: "Use Streamable HTTP transport". For existing servers on SSE (Server-Sent Events), the wording is softer: "Consider migrating to Streamable HTTP". The draft says existing SSE servers will continue to work, though they may see reduced session persistence and more frequent re-initialization over time. These action items come from a document whose status is "Draft - needs comms review".